`@anthropic-ai/bedrock-sdk`, the Anthropic SDK for AWS Bedrock, extends the main Anthropic TypeScript SDK, which is published on npm as `@anthropic-ai/sdk`. Because one library builds on the other, the main SDK's usage guide, kept in the `anthropics/anthropic-sdk-typescript` repository on GitHub, also serves as the place to find more detail on how to use the Bedrock library.